**Q: The SDK nests `increaseRequests` inside `spendLimits`, so the URL must be `/spend_limits/increase_requests`. Correct?**

It isn't. The nesting exists only in the Anthropic TypeScript SDK's property chain. Over HTTP, the beta spend limit increase request endpoints use their own segment, `spend_limit_increase_requests`, directly under `/v1/organizations/`.

```ts
const requests = await client.beta.organization.spendLimits.increaseRequests.list({ ...params });
const request = await client.beta.organization.spendLimits.increaseRequests.retrieve(spendLimitIncreaseRequestID);
```

Listing sends GET /v1/organizations/spend_limit_increase_requests and returns `BetaSpendLimitIncreaseRequestsPageCursor`. Fetching a single request by ID sends GET /v1/organizations/spend_limit_increase_requests/{spend_limit_increase_request_id} and returns `BetaSpendLimitIncreaseRequest`.